**When one agent's network link goes silent**

With many agents calling the Claude API in parallel, one connection can drop in the middle of a request. Anthropic's orchestration mode example for the Python SDK confines the damage to that single subagent, so the remaining work is not held up by a reply that never arrives. It does this by bounding every subagent request in time, at 600 seconds in the example. The setting responsible is the `timeout` argument, filled from `REQUEST_TIMEOUT_SECONDS`:

```python
with client.messages.stream(
    model=model,
    max_tokens=64000,
    messages=messages,
    timeout=REQUEST_TIMEOUT_SECONDS,  # 600
) as stream:
    response = stream.get_final_message()
```